**Who actually produces the data copies for evals, and has Anthropic dealt with customer PII in them?**

Often you need engineering teams for this. According to Anthropic's article "Don't let infrastructure slow down your agent build" (December 14, 2026), you must often work with them to set up staging or UAT (user acceptance testing) environments that automatically create time-stamped replicas of the backend data needed to build evals. As for PII, meaning personally identifiable information, the article gives one case. On an engagement run by Anthropic's forward deployed engineers (FDEs), the eval data contained customer PII, and Anthropic agreed to work with that data only inside the customer's network.